A music-licensing tool offers record labels a "Reconnect" button that simply reopens the approval screen. One label's admin has pressed it four times, approved each time, and the tool still has no new credentials.

The tool bills its Claude API usage to each label's Claude organization through Linked billing, which is in beta on Claude Platform. Its connections, the links between a label's organization and a user profile, carry the scopes `billing:attribution offline_access`. When a customer approves those same scopes again, the code exchange that follows returns `invalid_grant`, and the connection stays as it was.

To get new OAuth tokens for such a connection, the tool has to do two things in order:

1. Unlink the customer.
2. Have the customer link again.

The button's current behavior does suit a connection with `billing:attribution` alone, where a repeat approval returns the same connection ID and a new access token.